Grace, a senior employment attorney at a hospital group, is wary of settings that change silently. She wants to replace an escalation contact, but only after seeing what is stored now and what the edit will affect.

The `customize` skill in the employment-legal plugin, from Anthropic's anthropics/claude-for-legal repository, lays out an order for every change to the practice profile, the plugin's saved settings. Claude is told to show the current value, ask for the new value, explain what changes downstream, confirm, and then write it to the config. Writing comes last, so Grace sees the old contact and the consequences before anything is saved.

A further rule in the skill reads: "One change at a time. Don't re-ask the whole interview." Grace runs `/employment-legal:customize`, deals with the one contact, and is not taken back through the cold-start setup questions.